**Q: I'm sketching a page-layout explorer with the Playground plugin, and I'm wondering how people are supposed to pick between, say, a sidebar and a top nav. And can they see how it behaves on narrower screens?**

Both cases are covered by the design-playground template of the playground skill (Playground plugin, anthropics/claude-plugins-official). Layout structure is chosen with clickable cards, and the template's example set is sidebar-left / top-nav / no-nav, so the user clicks a card to pick an arrangement. Responsive behavior gets a different control, a viewport-width slider. Dragging it changes the width, and the user can watch a grid reflow at breakpoints, the widths where the layout rearranges itself.